At a consultancy, data engineer Yusuf joins Claude spending rows to internal tables of teams, people and channels. The join on people finds no matches, because he compared against claude.ai user IDs.

His rows come from `GET /v1/organizations/analytics/cost_report`, the legacy cost report for Claude Enterprise organizations (`read:analytics` scope). The example identifiers show the forms to expect:

- `organization_id`: `"org_013FP9SaFPBg7Kw7fetjn6cF"`
- `rbac_group_id` (an RBAC group, or team): `"rbac_group_012rppKaSVsmTo6NqRDXQXNF"`
- `claude_tag_user_id`: `"U0123ABCDEF"`
- `slack_channel_id`: `"C0123ABCDEF"`

`claude_tag_user_id` is the Slack user ID of the member to whom Claude Tag (Claude in Slack) usage is attributed, not a claude.ai user ID, so Yusuf must match it against Slack IDs. The last three fields are populated only when in `group_by[]`, and `claude_tag_user_id` cannot be combined with `group_by[]=rbac_group_id` or the `rbac_group_ids[]` filter. New integrations should use `GET /v1/organizations/analytics/cost`.